An app that knows roughly where its user is can have Claude's web search return results suited to that place. One detail is enough: a city, a region or state, a country, or a time zone. The object must also declare `"type": "approximate"`, the only permitted type.

```json
{
  "type": "approximate",
  "city": "San Francisco",
  "region": "California",
  "country": "US",
  "timezone": "America/Los_Angeles"
}
```

In the Claude API, this object is the value of the web search tool's `user_location` parameter.